An Owner at a logistics firm set organization policies in Claude Code admin settings. After the infrastructure team switched the company's runners to call models through Google Cloud, he noticed that sessions no longer followed those policies.

This is expected in Claude Code self-hosted environments, a public beta on Team and Enterprise plans in which a runner process you deploy executes cloud sessions. When a session sends model requests to Amazon Bedrock or Google Cloud's Agent Platform, two kinds of policy from claude.ai never arrive: server-managed settings, and the organization policies an Owner sets in Claude Code admin settings. Claude Code therefore doesn't enforce them inside the session.

The fix is to put every rule the company relies on in the managed settings file of the runner image. Because a requeued or resumed session can run on a different runner, every runner in the environment should be configured the same way.